`eval/replay-results.md` is the file that Phase 3 (Validate) of the `oncall-setup` skill writes in Anthropic's oncall-kit repository. It records the outcome of replaying held-out past incidents through the team's draft triage playbooks. The file holds the table of grades, links for each incident, and a proposed diff for every diagnosis graded wrong (❌) or harmful (🚫). Each diff shows the playbook change that would have prevented that bad diagnosis.